**A zero with no error**

An internal dashboard for a Claude Enterprise organization may suddenly show zero spend for someone who has been working with Claude all week, while every API call succeeded. The explanation can be a spend reading that was temporarily unavailable, which the Spend Limits API reports as `"0"` instead of returning an error. A real zero and a missing reading therefore show the same value. The field that behaves this way is `period_to_date_spend`, and it is meant as informational data.